**`sshClientPath` and the default `ssh` lookup in Claude Desktop**

`sshClientPath` is the Claude Desktop setting with which an administrator pins one OpenSSH installation for SSH remote sessions. When no installation is pinned, the app runs whichever `ssh` program comes first on the user's `PATH`. On macOS and Linux there is one addition: in some cases the app can also run the system program at `/usr/bin/ssh`.